Setup repairs for MCP tunnels in Claude Enterprise include two actions: running setup again, and revoking a CA (certificate authority) that is unused. A related fix has its own procedure, which corrects a wrong domain or ID after setup has stored it. Both are distinct from troubleshooting, which matches a symptom or an error to its fix.